Claude for Google Workspace, which is in beta, covers Docs, Sheets and Slides. Claude for Microsoft 365 covers Excel, PowerPoint, Word and Outlook. Anthropic says the sidebar will feel familiar to an organization that uses both suites, and that teams can use Claude in whichever suite they work in.